**Q: Am I reading math-olympiad correctly that the no-web rule also covers the orchestrator, even for a quick answer check?**

Yes. Anthropic's math-olympiad skill has a rule called "Orchestrator self-restraint" that applies to the orchestrator, the agent that launches the others. The orchestrator must not web-search the problem "to help" the deep-mode agent, which is the untimed agent launched after an abstention and is itself barred from the network. Fetching an AoPS thread "just to check the answer" is ruled out as well. The skill gives two reasons for the ban: the lookup contaminates the skill's output, and it misrepresents the skill's capability.